A page that a Claude Tag session published and the transcript of that session are under different retention rules. The page is treated like any other shared artifact in the organization, while the transcript and Claude's memory notes are outside that rule. The session itself can be deleted by a retention period covering cloud sessions, where the organization has one. The rule that reaches the published page, but not transcripts or memory, is the custom data retention setting for chats, projects, and artifacts.